# Decision guide: can you call Replace IP Allowlist, and with which credential?

The Claude API endpoint `POST /v1/organizations/ip_allowlist` overwrites an organization's IP allowlist, its list of accepted address ranges. Four questions show whether a call can get through.

**1. How is the organization managed?** If it is managed through a cloud provider, the IP Allowlist API is not available. The API, which is in beta, serves Claude Enterprise and Claude Console organizations.

**2. Which credential fits?** That depends on the organization type.

- *Claude Enterprise:* use an organization-level Admin API key that carries the `write:ip_allowlist` scope.
- *Claude Console:* choose an Admin API key, an OAuth access token with the `org:admin` scope, or a personal key or service account key. A personal or service account key qualifies only when it isn't scoped to a workspace and its linked account has the admin role.

A workspace-scoped service account key therefore doesn't qualify in a Claude Console organization, even when its linked account is an admin.

**3. Is the beta header present?** Every request needs `anthropic-beta: admin-ip-allowlist-2026-10-22`. Leaving it out yields `404`. The same status comes back when the organization is not enabled for this beta, so a `404` has two possible explanations to check.

**4. Where does the request come from?** When the allowlist is enforced and holds a range, a request sent from an address outside the list returns `403`. Under those conditions, run the call from a machine whose address the current list covers.